**`resource` is sent whether or not it is supported**

The `resource` parameter (RFC 8707) identifies the MCP server for which a Model Context Protocol client requests a token. Its use is unconditional in version 2026-07-28 of the MCP authorization specification: clients MUST send it regardless of whether the authorization server supports it. A client therefore includes `resource` in its authorization and token requests without first making that depend on the authorization server's capabilities.